A business analyst at a furniture retailer uses Claude in Cowork, Anthropic's agentic desktop application, and wants help turning sales exports into charts that are well chosen and readable. She wonders whether Anthropic publishes anything for that.

Anthropic's GitHub repository anthropics/knowledge-work-plugins contains the Data Analyst plugin, named `data`, which is primarily designed for Cowork and also works in Claude Code. One of its skills, data-visualization, covers four areas: guidance on selecting a chart, Python code patterns using matplotlib, seaborn and plotly, design principles, and accessibility considerations. The skill's file is `data/skills/data-visualization/SKILL.md`. The plugin is installed with two commands:

```
claude plugin marketplace add anthropics/knowledge-work-plugins
claude plugin install data@knowledge-work-plugins
```